**A blank screen and dropped connections while Claude reasons**

Hikers using a route-planning site type a long itinerary question, then watch an empty box until the connection gives up. The backend calls Claude Sonnet 5.6 through LiteLLM. Before the migration, the page filled the wait by streaming a condensed account of the model's reasoning.

Those accounts are thinking summaries, and their timing changed. Claude Sonnet 5.6 delivers each summary only once the reasoning has ended, so there is no summary text to display during the wait.

The site has two things to fix. For the display, it can show progress some other way, or swap the summaries for thinking titles, a feature that is in beta. For the dropped connections, the code has to avoid timing out while Claude thinks. That warning applies to LiteLLM and to any client that waits for text.